**Do files in `/workspace` outlive a suspend?**

For a CMA session on the direct path of `cma-dispatcher` (no SandboxClaim; the dispatcher creates the Sandbox), the answer depends on what backs the mount. Files persist when the dispatcher's workspace claim is in use: the resulting PVC belongs to the Sandbox, stays through the suspend, binds again on resume and disappears only when the Sandbox is deleted. Files are lost with the suspended pod when an explicit emptyDir backs `/workspace`, which is the result of `-workspace-claim-size 0`.